A community health worker in regional Australia notices that genetic reference data often leaves out the people she serves, and she wants to know whether any research group is trying to fix that. The Centre for Population Genomics, where Professor Daniel MacArthur works, is one. It is a joint initiative of the Garvan Institute and the Murdoch Children's Research Institute. MacArthur said the Centre focuses on how genomics can improve medicine, and in particular on implementing these technologies equitably across different populations. Among its projects, he named a partnership with underrepresented communities across Australia, meant to make sure those communities are represented in future genomic resources. He added that the Centre also has a strong focus on improving the diagnosis of genetic disorders.